**Reviving a terminated session by messaging it?**

*One of my Claude Managed Agents sessions has the status `terminated`. I assumed I could attach with the `ant` CLI, type a follow-up and get it going again.*

The terminal view of `ant beta:sessions connect` won't let you do that. When a session is `terminated`, the view is read-only, and the same applies to a session that has been deleted. You can look at what the view shows, but the steering actions it normally offers, such as sending a message, interrupting the agent, or allowing or denying a tool call, aren't available there. This applies to `ant` CLI version 1.32.0 or later, which the command requires.